**Sample incident review: a refresh token pasted into a shared chat**

This hypothetical review concerns an app that uses signing in with Claude, a Beta Service that might not suit production use. One user's refresh token was exposed. The team responded by unlinking that user's sign-in connection, the lasting link between the app and the user's Claude account.

**What happened.** The on-call engineer chose the Claude Console but lacked the Admin role, which viewing connections requires. An administrator took over, opened the app from the OAuth apps page at `https://platform.claude.com/customers/oauth-apps`, and went to **User events**. There she found the user's `sub` and copied the latest **Connection ID**. On **Overview** she matched the ID to a row, chose **Unlink** from its menu and confirmed.

**Finding 1: the first status update overstated the result.** It said that all access had ended. Only the refresh token dies at once. The access token can keep working for a few minutes, and an ID token holds until it expires, 10 minutes after issue.

**Finding 2: the team knew one route of three.** The app could have called the revocation endpoint itself, and the user could have unlinked on claude.ai. The user's route is also the fallback when the Connection ID cannot be found in the Console.

**Finding 3: support promised to "restore the link."** No such operation exists. An unlink is permanent, whoever performs it. The user has to sign in and approve offline access again, and Anthropic then makes a new connection.

**Actions.** List who holds the Admin role in the on-call notes, add the three token timings to the status template, and rewrite the support reply so that it asks the user to sign in again.